Scores sometimes vanish in a school gradebook assistant. A teacher says "Create Quiz 4 and enter these marks," Claude requests both actions in one turn, and the backend launches them simultaneously. Now and then the marks arrive before the quiz exists.

The Claude API lets Claude place several tool calls in one turn, which is called parallel tool use, but it doesn't require running them at the same time. Calls might be better run one after another when the tools have side effects, share state, or have ordering requirements. The gradebook tools meet all three conditions: both write data, both touch the same quiz record, and creation has to come first.

The fix is to execute the `tool_use` blocks sequentially, then return one `tool_result` for each, all in the next user message. Independent, read-only lookups are usually still safe to run concurrently.